**No message processing, no working Zoom Windows SDK**

Without Windows message processing, the Zoom Windows SDK will not work, so an app waiting on any SDK callback must keep handling messages the whole time. Whether the message loop, the code that reads and dispatches those messages, is doing its job can be verified by testing that callbacks fire. Both points, the mandatory processing and the callback test, are among the key takeaways of the Windows message loop guide that ships with the Zoom plugin in the anthropics/knowledge-work-plugins repository.